**What does a GitHub Actions job need so `ant apply` can log in through Workload Identity Federation?**

It needs two permissions, four environment variables and one step that fetches a token. `id-token: write` lets the job request its identity token, and `contents: write` lets it push `claude-lock.json`, the lockfile in which `ant apply` tracks Claude API resources.

```yaml
permissions:
  id-token: write
  contents: write
env:
  ANTHROPIC_FEDERATION_RULE_ID: fdrl_...
  ANTHROPIC_ORGANIZATION_ID: 00000000-0000-0000-0000-000000000000
  ANTHROPIC_SERVICE_ACCOUNT_ID: svac_...
  ANTHROPIC_IDENTITY_TOKEN_FILE: /tmp/gha-jwt
```

Replace the placeholder IDs with those of your federation rule, organization and service account. Ahead of the apply step, write the GitHub OIDC token to the file that the last variable names:

```bash
curl -fsS -H "Authorization: Bearer $ACTIONS_ID_TOKEN_REQUEST_TOKEN" \
  "$ACTIONS_ID_TOKEN_REQUEST_URL&audience=https://api.anthropic.com" \
  | jq -r .value > "$ANTHROPIC_IDENTITY_TOKEN_FILE"
```